**Q: How much lead time does a CA replacement need under the "Your own CA" option for MCP tunnels in Claude Enterprise?**

More than 90 days. Read the expiry date of your certificate authority (CA) on the tunnel's page in claude.ai, count back, and set your own reminder earlier than the 90-day mark. The page's built-in warning won't help here: it appears 30 days before the last valid connect token or CA expires, well after your deadline has gone by.

The server certificate is a separate item under this option. Its expiry date is in your install rather than on the tunnel's page, and your job there is to check that the daily renewal runs in each install of the tunnel stack.